Sealed Safety Data has a limit that platforms using Enterprise Frontier Safeguards (EFS) should know. It's the encrypted copy of a platform's prompts and instructions in a customer's own bucket, unreadable to the customer's team. The encryption doesn't rule out inference, though. When the customer holding the bucket also sends requests, they might infer text that the platform (the business serving them with Claude) adds to those requests, even with no Safety Case, the record their team reviews. System prompts, tool definitions and tool results are all included, so secrets should be kept out of them.